The Noibu plugin is an entry in the Claude plugin marketplace that is built for ecommerce. It connects Claude directly to three kinds of data from a store: session data, error data, and conversion data. Claude reaches that data through Noibu, the service the plugin is named after.